A graduate student named Leopold is writing a research paper on coastal erosion. Each time a question occurs to him, he opens a fresh Claude chat, attaches the same eight articles and asks. His allowance disappears quickly, and the attaching itself is tedious.

A Claude project suits this work. Leopold can add all of his reference materials to the project's knowledge base once, then ask multiple questions about them while using fewer messages than if he uploaded them each time. The reason is caching: uploaded project documents are cached, and cached portions count less against usage limits than new content when they are referenced again. One condition applies. Caches expire after a period of inactivity, so if Leopold sets the paper aside for a long break, his first message on returning counts the content in full again.